Hana is a solutions architect explaining to new colleagues how a request from a Claude Code task on company hosts reaches an internal package registry when a credential-adding proxy sits in between.

The setup is a Claude Code self-hosted environment (public beta on Team and Enterprise plans, off by default) with a self-hosted Agent Proxy, which is in public beta and needs Claude Tag. Runners, the programs that execute sessions, and the sessions themselves send their requests to the Agent Proxy. The proxy then does three things:

- It checks the requests with Anthropic.
- It forwards API calls to Anthropic.
- It forwards allowed requests to the hosts that sessions call, such as the registry.

One component takes another path. The optional orchestrator, which starts runners, polls Anthropic directly, so Hana tells colleagues that it connects to Anthropic without passing through the Agent Proxy.